**Specification Checklist for a Skill Written by `build-agent`**

When the `build-agent` skill in Anthropic's Small Business plugin turns an owner's routine into a new skill, the result is a real skill in the same shape as the rest of the plugin. It consists of a `SKILL.md` file with frontmatter and numbered steps, and it gains a `reference/` folder only if the detail warrants one. The standard it must reach is the one applied to every shipped Small Business skill.

- [ ] **Naming.** The skill's name and its folder match, in lowercase with hyphens.
- [ ] **Description.** It is written in third person and states both what the skill does and when to trigger it.
- [ ] **Fallback.** A real fallback exists for when a connector is missing.
- [ ] **Approval gates.** Anything consequential has a checkpoint at which the owner approves.
- [ ] **Numbers.** The skill never invents a number, and missing data is reported as missing.

Vocabulary is handled by a separate instruction. Claude is told to use the owner's own terms and to avoid generic business language, so an owner who speaks of "the carrier file" gets a skill that says carrier file. The stated reason is trust: an owner will not let a skill full of unfamiliar words run unattended.

The owner's wording matters again at registration, which follows a test run. Claude is to add the new skill to `smb-router`, the router through which plain-English requests reach it, and to record the trigger phrases that the owner actually uses. Where the task recurs, Claude offers to schedule it.